How does a parameter of a Claude API tool become optional? By omission. Take a `get_weather` tool with two properties, `location` and `unit`. The tool needs a place, whereas the temperature unit can fall back to a default. The tool's `input_schema` (the JSON Schema for its inputs) expresses this by naming just one property in its `required` array:

```json
"required": ["location"]
```

Because `unit` is absent from that list, it is optional. The recommended design keeps `required` to the truly necessary inputs and gives the rest defaults.